**App page in the Claude Console: pre-link review**

The app's page in the Claude Console shows whether a Linked billing app (beta on Claude Platform) is fully set up. Check that:

- No warning says the app can't authenticate.
- **Client authentication** displays the identity provider, its **Expected audience**, the operator service account and the default workspace.
- **Permissions** displays `billing:attribution` turned on under **Billing**, plus **Offline access** if you chose refresh tokens.

A saved change can take a few minutes to reach `auth.claude.com`, so wait that long after your last change before linking a customer.